One guardrail in the Zoom plugin's iOS Join/Start Pattern, a Meeting SDK example in the anthropics/knowledge-work-plugins repository, concerns ordering: "Register delegates before initiating meeting transitions." Delegates deliver events to the iOS app, such as the user and video delegate events that the attendee join flow observes. The guardrail applies to the attendee flow and to the host start flow alike.